`MessageDisplay`, the Claude Code hook event for replacing assistant text on screen, has no matcher support. It fires for every assistant message that streams text. A message that contains no text, such as a response made up only of tool calls, doesn't trigger it. The hook is given assistant message text and nothing else, which leaves tool results and whatever you type rendered as they are.